**`"!acme-ci"`: excluding a machine user in Claude Approvals**

A login prefixed with `"!"`, such as `"!acme-ci"`, takes that account out of a rule's set of approvers in a Claude Approvals policy file:

```yaml
seats: [{ count: 1, from: [humans, "!acme-ci"] }]
```

This is how a machine user, meaning an agent that works under a user account other than `claude`, is excluded. For protected files (files that control how pull requests are reviewed), the set goes in a rule whose `paths` name those files, and that rule is marked `nested: inherit`.